An app role granted after a self-hosted Claude Managed Agents server has started doesn't apply until the server obtains its next token. When your model gateway's Microsoft Entra ID app registration demands a role, make the assignment ahead of startup. The role goes to the server's own Azure identity, configured as it would be for Microsoft Entra ID with Microsoft Foundry. That identity is the one that receives tokens when `inference.credentials.supplier` is `azure`.